**Is there anything in the Claude marketplace for looking through software lifecycle data in a regulated setting?**

Yes. Ketryx is listed in the Claude marketplace on claude.com, at claude.com/marketplace/plugins/ketryx, and its one-line description reads "Search and explore regulated software lifecycle data." The listing has an "Add to Claude" link, so Ketryx can be added to Claude from that page. The listing calls the offering Ketryx MCP and says that it gives AI tools direct access to a user's unified compliance data. Among the tools it names are find_projects, find_versions and hybrid_search_items.